A solar-yield estimator runs scripts that read a weather provider's key from an environment variable, and it also calls a tool server that requires sign-in. The developer has been pasting both secrets into the opening message of every run.

Claude Managed Agents (beta) has vault credentials for this. They cover both needs: authentication to MCP servers and environment variables. A session receives them through the optional `vault_ids` array on the CreateSession request, which lists vault IDs:

```json
{
  "agent": "agent_abc123",
  "environment_id": "env_abc123",
  "vault_ids": ["vlt_abc123"]
}
```

In Python and TypeScript, `client.beta.vaults.create` creates a vault and `client.beta.vaults.credentials.create` creates a credential in it. The vault's ID then goes into `vault_ids` when calling `client.beta.sessions.create`. A session that needs no such credentials can omit the field.